An organization admin who opens the Claude Console to give a build pipeline, a server, or a cluster short-lived tokens for the Claude API follows the guide written for the team's identity provider. That provider is the service, GitHub Actions for instance, that issues the workload a signed token describing it. The feature the admin is configuring is Workload Identity Federation (WIF).